**What `code_execution_20260120` adds**

`code_execution_20260120` is a version of the code execution tool in the beta Claude Messages API. It builds on version `code_execution_20250825` by adding REPL state persistence, under which Python interpreter state carries across requests that reuse the container when programmatic tool calling is used. The later version `code_execution_20260521` is also a code execution tool with REPL state persistence.

```json
{"type": "code_execution_20260120", "name": "code_execution"}
```